**Why confirming agent access to an MCP server takes a live session**

A developer who has just stored a secretless credential in a Claude Managed Agents vault may want to verify it before use. The create call can't confirm it, because no request reaches the MCP server at that point. The endpoint that validates OAuth credentials can't confirm it either, because this credential type is unsupported there. Running a session is the way to test. This applies to credentials whose `type` is `wag`, the workload authorization grants that are in beta under the header `managed-agents-2026-04-01`.